Devon, a student writing his first inventory bot for a bike shop, described his stock-lookup function to Claude through the Claude API and expected Claude to run it. Nothing happened in his database logs, and he wondered whether the function was broken.

The function is fine; nothing has called it yet. In tool use with the Claude API, Claude does not execute tool functions. Claude sends a ToolUse block, which asks for a particular tool, and the developer's own server is the one that runs the function. The server then sends the output back to Claude in a ToolResult block. When a question needs several tools, this exchange repeats: Claude asks, Devon's server executes and replies, and Claude may ask again. Devon's missing piece is server code that reads each request, calls the function and returns the result.